One of the overall behavior rates in Microsoft Clarity jumped last month for a regional news site, and the product manager, Aisha, is puzzled. She also knows that a campaign brought in far more phone visitors. Did people start behaving differently, or did the audience simply change shape?

The `clarity-cohort-mix-decomposition` skill in the Clarity Insights Skills - Automations.app plugin, listed on the Claude marketplace, targets this question. It explains changes in aggregate Clarity behavior rates by separating two things: within-cohort rates, meaning the rates inside each group of visitors or pages, and changes in device, source or page-template composition. The skill does this using a compatible numerator and denominator. For Aisha, the split distinguishes a shift among phone users themselves from a larger share of phone users in the total.